**Retrospective: why our new MCP tunnel was absent from the server list**

*What happened.* We created an MCP tunnel in the Claude Console. MCP tunnels, in research preview on Claude Platform, route Claude's traffic to MCP servers in a private network. A developer began a Claude Managed Agents session, clicked **MCP server** under **MCP servers**, opened **Select a server**, and found no tunnel at the top of the menu.

*First cause.* The tunnel had no CA certificate. We use the manual flow, and our admin had tried to register one by dragging the CA's private key file into the **Add certificate** window. The Console refused it, as it does for any private-key material and for content that is not a `BEGIN CERTIFICATE` block. Nobody followed up. Anthropic verifies inner TLS to our proxy against the CA certificates registered on the tunnel, so a tunnel without an active one accepts no connections and is left out of the picker.

*Fix.* The admin clicked **Choose file** and selected the certificate itself. Accepted inputs are a `.pem`, `.crt`, or `.cer` file no larger than 8 kB, or PEM text pasted directly. After **Add certificate** was clicked, the list showed a fingerprint and an expiry, and the slot count on the **Certificates** header went up. That used one of the two active-certificate slots that a tunnel has.

*Second cause.* The menu still lacked the tunnel, because the developer's sidebar workspace picker pointed at another workspace. **Select a server** offers only tunnels that meet two conditions: they belong to the selected workspace, and they have an active CA certificate. Switching workspaces made the tunnel appear.

*Action.* A certificate upload now counts as finished only when the fingerprint is visible in the list.